**What detail comes with each recommendation in the `/seo-audit` action plan?**

Four pieces of information, according to the `/seo-audit` skill in Anthropic's marketing plugin (repository anthropics/knowledge-work-plugins). First, the item says what to do, and the skill requires this to be specific and concrete. Second, it states the expected impact as high, medium or low. Third comes an effort estimate. Finally, the item lists dependencies, if there are any. This format applies to every action item in the plan, whether it sits under Quick Wins for this week or under Strategic Investments for the quarter.